Four teachers are organizing a surprise farewell for the head of their department, and they already have a private channel for it. Priya wants Claude to draft the running order for the evening. Posting in the all-staff channel would spoil the surprise, and a direct message would leave her three co-organizers out.

With Claude Tag, Claude is asked wherever a teammate would be asked, starting from who the work is for. This work is for one specific group, so Priya asks Claude in that group's private channel.

A private channel is the right place only when the work truly belongs to the group. If the four of them later want a general template for school events that any colleague could use, the public channel is the better place, because asking in private would hide work that had no need to be hidden.